Replacing the certificate authority (CA) of a Claude Enterprise MCP tunnel some time after installation requires outbound access to `api.anthropic.com` over 443 TCP. The same holds for every other run that uses a setup token. In all of these cases the connection comes from the tunnel stack's setup component, which is called `setup`.